**We had a Q1 planning call and I'd love to have Claude turn it into a Zoom Doc. What sequence does the Zoom plugin follow for that?**

The Zoom plugin's zoom-mcp skill, in Anthropic's knowledge-work-plugins repository, gives a four-step pattern named "Search Then Create a Zoom Doc". Claude finds the meeting with `search_meetings` and calls `get_meeting_assets` with the meeting ID or UUID. The third step is a change of server: Claude switches to the dedicated zoom-docs-mcp server. Finally it calls `create_file_with_content` with the `file_name` and `content` parameters.

```text
Step 1:
search_meetings
  q: "Q1 planning"

Step 2:
get_meeting_assets
  meetingId: "MEETING_ID_OR_UUID"

Step 3:
switch to the dedicated zoom-docs-mcp server

Step 4:
create_file_with_content
  file_name: "Q1 Planning Summary"
  content: "# Decisions\n\n- ..."
```